# Incident review: a chat message that broke a paused script

**System.** A sales assistant on the Claude API uses `claude-sonnet-5-5` with programmatic tool calling, the feature in which Claude writes code that calls an application's tools from a code execution container (tool version `code_execution_20260120` or later).

**What happened.** The user typed a follow-up while Claude's script was waiting on `query_database`. The application attached the typed words to the same `user` message as the result:

```json
{
  "role": "user",
  "content": [
    {
      "type": "tool_result",
      "tool_use_id": "toolu_abc123",
      "content": "[{\"customer_id\": \"C2\", \"revenue\": 38000}]"
    },
    { "type": "text", "text": "Only show me this quarter." }
  ]
}
```

That message is invalid. As long as programmatic calls are pending, the reply holds `tool_result` blocks and nothing more, and placing the text last does not make it acceptable.

**Why nobody expected it.** The assistant previously used regular client-side tool calls, where text after the tool results is permitted. The stricter rule covers programmatic (code execution) calls alone, so the old habit became a bug once `query_database` was called from code.

**Fixes.**

1. The application now sends the results by themselves and holds any typed text until no programmatic call is pending.
2. It also checks that each result's `content` is a string or `text` blocks. Image, document and other block types are rejected for programmatic calls.
3. The team moved its quote-approval tool back to direct calling. Tools that need the user's feedback immediately between calls are a weak fit for programmatic calling. The assistant's account-research tools stayed programmatic, since agentic search and retrieval, with its repeated querying and result filtering, is a strong fit.